Bash and Text Editor are two tools on Claude Platform that share a pair of resources: each has a schema, and each has a reference implementation. They differ in what else comes with them. Security considerations are attached to the Bash tool and should be reviewed before using it. The Text Editor tool has a set of commands.